A warehouse inventory tool stores only an ID for the instruction bundle it hands to Claude. While debugging, the developer wants to see what that ID refers to, which revision is newest and when the bundle was created. So far he has looped through the full list to find a match.

One lookup on the Claude API is enough. The bundle is an Agent Skill, a folder of instructions, scripts and resources, and the Python SDK's `client.skills.retrieve()` fetches details for a specific Skill from its `skill_id`. The result includes `display_name`, `latest_version_id` and `created_at`:

```python
client = anthropic.Anthropic()

skill = client.skills.retrieve(skill_id="skill_01AbCdEfGhIjKlMnOpQrStUv")

print(f"Skill: {skill.display_name}")
print(f"Latest version: {skill.latest_version_id}")
print(f"Created: {skill.created_at}")
```

Those three fields give him the Skill's label, the ID of its most recent version and its creation time.